Signals stay with the server when a self-hosted Claude Managed Agents (beta) SDK worker shares a process with a webhook server. Having the worker take them over is not allowed. You still need SIGTERM and SIGINT to end in a canceled worker, and `EnvironmentWorker` has no signal handlers of its own to do that. The place for the cancel call is the shutdown hook that the webhook server itself provides.